**My company uses Claude in Word via Vertex AI. How can I still use my voice?**

*I really prefer speaking to typing, but IT says Claude's voice prompts aren't offered in our setup. Am I out of luck?*

Not entirely. Your IT team is right that Claude for M365 doesn't offer its dictation feature when it connects through a third-party platform, which includes Google Cloud Vertex AI, Amazon Bedrock, Microsoft Foundry, and LLM gateways. Only organizations using direct Claude authentication get it. You can use one of two substitutes instead: your operating system's built-in dictation, or the dictation feature of your Office application. That advice holds whether you work in Excel, PowerPoint, Word, or Outlook.